**`BetaThinkingBlockBinding`**

`BetaThinkingBlockBinding` is an object in the Claude beta Messages API that holds the controls for block binding. These controls determine what happens when a thinking block that the request sends back fails the conversation check, meaning the block came from a different conversation or the messages before it have changed since it was created. All of the object's fields are optional, and an empty object selects every default:

```json
{}
```